Luis teaches astronomy and writes web code in his spare time. He would like his students to explore a model of the solar system by opening a page in the headset's browser, and he wants to build it as a web app.

For this he can turn to hz-iwsdk-webxr, one of the skills in the Meta VR plugin from the Claude marketplace. It builds WebXR experiences for Meta VR and Horizon OS using the Immersive Web SDK, abbreviated IWSDK. The description says to use it "when creating web-based VR/MR apps for Quest Browser," which is what Luis has in mind.

The listed coverage of hz-iwsdk-webxr is ECS architecture, Three.js integration and spatial UI. Luis gets the skill by opening the Meta VR plugin's marketplace page and choosing "Add to Claude".